Code that audits spend caps on Claude Managed Agents sessions will find no dedicated "removed" flag in the event stream. When a session's cap is taken away, which cannot be undone, the evidence is a null budget on the `session.updated` event. The event mirrors the request that caused it: updating the session with `budget: null`.